A validation error on a Claude Messages API request that lists remote MCP servers can come from a server that has no toolset. The beta MCP connector expects one reference per server: a definition in `mcp_servers` cannot go unreferenced, and it cannot be referenced by two toolsets. The reference lives in `tools` as an `mcp_toolset` entry such as `{"type": "mcp_toolset", "mcp_server_name": "example-mcp"}`, and the value of `mcp_server_name` has to equal that server's `name`.